**One process for page and API in the Chat SDK quickstart**

Running the research analyst from `managed-agents/chat-sdk` in anthropics/claude-quickstarts on a local machine takes only a single process. That Node process delivers the browser chat page and also answers the API routes defined in `src/app.ts`, and the chat UI comes from the same port the server listens on, set by `PORT`. In this Chat SDK × Claude Managed Agents quickstart, the file that plays the part of local host for both pieces is `src/main.ts`.